# How long a Claude Code hook may run

Claude Code gives every hook a time limit. The default depends first on the hook's `type` and then, in several cases, on the event that triggers it.

| Hook type | Default timeout | Event-specific defaults |
| :- | :- | :- |
| `command`, `http`, `mcp_tool` | 10 minutes | 30 seconds on `UserPromptSubmit`, `Interrupt`, `PreModelSwitch` and `PostModelSwitch`; 10 seconds on `MessageDisplay` |
| `prompt` | 30 seconds | none |
| `agent` (experimental) | 60 seconds | 30 seconds on `UserPromptSubmit` |

A `command` hook runs a shell command, and an `http` hook POSTs event data to an endpoint. A `prompt` hook makes a single LLM call, while an `agent` hook spawns a subagent that can use tools.

The same script can therefore have very different allowances. Attached to `PostToolUse`, a command hook has 10 minutes. Attached to `UserPromptSubmit` it has 30 seconds, and on `MessageDisplay` it has 10.

Any of these defaults can be replaced for one hook with its `timeout` field, which is counted in seconds. Writing `"timeout": 120` on an agent hook gives it two minutes.

`SessionEnd` follows a separate rule. Hooks on that event, whatever their type, share a single budget of 1.5 seconds. When settings give a hook a longer `timeout`, Claude Code raises the shared budget to match, with a ceiling of 60 seconds. A `SessionEnd` command hook with `"timeout": 20` lifts the budget to 20 seconds, while one with `"timeout": 300` lifts it only to 60.